The Google Compute Engine MCP server in the Claude marketplace includes three tools for instance group managers and three for instance templates. The instance group manager tools are `get_instance_group_manager_basic_info`, `list_instance_group_managers` and `list_managed_instances`. For templates, the listing names `list_instance_templates`, `get_instance_template_basic_info` and `get_instance_template_properties`.